**Get Review Item**

Get Review Item is a beta endpoint of the Claude API. It returns a message that Anthropic flagged for the caller's organization to review, including the message's request and response. The item's ID replaces `{item_id}` in the path:

```http
GET /v1/compliance/review/items/{item_id}
```

If the message was recorded with a user profile, the caller sends that profile's ID in the `anthropic-user-profile-id` header.